**`PRAGMA table_info(employees)` as schema context for Claude**

`PRAGMA table_info(employees)` is the SQLite statement that the Claude Cookbook SQL notebook runs to read the column definitions of its `employees` table. From each returned row, the Python code takes `col[1]` as the column name and `col[2]` as the type, writes one column per line, and wraps them in a `CREATE TABLE EMPLOYEES (...)` string that goes into Claude's prompt.

```python
schema = cursor.execute("PRAGMA table_info(employees)").fetchall()
schema_str = (
    "CREATE TABLE EMPLOYEES (\n" + "\n".join([f"{col[1]} {col[2]}" for col in schema]) + "\n)"
)
```